`prefersBorder` and `csp` are the `_meta.ui.*` keys that Anthropic's `build-mcp-app` skill places on the resource in an MCP app, the resource being what serves a widget's HTML. `prefersBorder: false` drops the host's outer card border on mobile. `csp.{connectDomains, resourceDomains, baseUriDomains}` declares external origins, and the default is block-all. The skill adds a warning that `frameDomains` is currently restricted in Claude.